**What should I gather before checking which of our customers can get zero data retention on Claude Platform?**

Start with a list of your end customers, meaning your platform's own customers, that includes each company's legal name and primary domain. Next, you need a user profile for every end customer you intend to mark as eligible for zero data retention (ZDR). If you separate eligible traffic from other traffic by workspace, you also need Legacy ZDR; that prerequisite is tied to the workspace approach. Two more items complete the set: your company's acceptance of the Platform Zero Data Retention terms, which is required to get Anthropic's eligibility list, and a credential with the developer role or higher.